**Q: I'm browsing Anthropic's financial-services repo and saw something called thesis-tracker. What is it for?**

Thesis-tracker is a skill in the equity-research vertical plugin of Anthropic's GitHub repository anthropics/financial-services. The file lives at `plugins/vertical-plugins/equity-research/skills/thesis-tracker/SKILL.md`. Vertical plugins in that repository bundle skills, slash commands and data connectors by financial-services vertical.

The skill's job is to maintain and update investment theses, meaning the stated reasoning behind being long or short a company. It covers both portfolio positions and watchlist names, and it tracks key data points, catalysts and thesis milestones over time. Like the rest of the repository, it produces draft analyst work product for review by a qualified professional, and Anthropic states that nothing in the repository constitutes investment advice.